A team lead is tired of restating the sprint length and standup time whenever a new session begins, and wants those basics written into the team's Claude plugin.

The `engineering-workflow` example plugin, from the create-cowork-plugin skill in Anthropic's knowledge-work-plugins repository, puts such details in `hooks/hooks.json` under a `SessionStart` hook:

```json
{
  "SessionStart": [
    {
      "matcher": "",
      "hooks": [
        {
          "type": "command",
          "command": "echo '## Team Context\n\nSprint cycle: 2 weeks. Standup: daily at 9:30 AM. Use ~~project tracker for ticket management.'",
          "timeout": 5
        }
      ]
    }
  ]
}
```

The `matcher` is an empty string, and the `hooks` array holds one entry with `"type": "command"`, the `command` itself and `"timeout": 5`. The command echoes a "Team Context" heading followed by sample sprint and standup details, which the lead can replace. It refers to the ticket tool as `~~project tracker`, a placeholder for whichever tool the user connects in that category.